A library's catalogue helper, coded in Go, can see that Claude wants to run its `find_book` tool. Two steps remain unclear to the volunteer developer: getting the requested title into a typed variable, and handing the answer back.

In the Anthropic Go SDK, the request arrives as an `anthropic.ToolUseBlock`. Its raw input JSON is available from `JSON.Input.Raw()` and decodes with `json.Unmarshal`. The output returns through `anthropic.NewToolResultBlock`, whose first argument is the tool use block's ID.

```go
toolResults := []anthropic.ContentBlockParamUnion{}
for _, block := range message.Content {
	switch variant := block.AsAny().(type) {
	case anthropic.ToolUseBlock:
		var input struct {
			Title string `json:"title"`
		}
		err := json.Unmarshal([]byte(variant.JSON.Input.Raw()), &input)
		if err != nil {
			panic(err)
		}

		b, err := json.Marshal(FindBook(input.Title))
		if err != nil {
			panic(err)
		}
		toolResults = append(toolResults, anthropic.NewToolResultBlock(block.ID, string(b), false))
	}
}
```

`FindBook` is the developer's own function, and its marshalled result is passed as a string.